**Why do Anthropic's Java snippets have no class and call `IO.println`? Is that some SDK helper?**

It isn't part of the SDK. Anthropic writes its Java SDK examples as JDK 25 compact source files, a format that allows a bare `void main()` entry point and uses `IO.println()` for output. The Anthropic Java SDK itself supports Java 8 and later, and its API calls don't change between supported JDKs.

To build an example on an earlier JDK, make two edits: change each `IO.println(...)` to `System.out.println(...)`, and move the body into `public static void main(String[] args)` inside a class.

```java
public class Main {
    public static void main(String[] args) {
        AnthropicClient client = AnthropicOkHttpClient.fromEnv();
        System.out.println("Client created");
    }
}
```

The SDK imports go above the class as usual.